# A daily check and its consequences for storage events

Anthropic tests customer-owned storage buckets once a day. The check covers each bucket that a workspace uses for Sealed Safety Data, along with buckets in the `draining` status, which workspaces have stopped using. Much of the behavior of the storage events in organization webhooks (beta, Claude API) follows from that schedule.

**Events lag behind the bucket.** A notification can come a day or more after something changes. The `external_storage.failed` event typically follows the failing check by about 15 minutes, and later checks don't send it again while the failure continues. Its counterpart, `external_storage.recovered`, normally comes within minutes of the next daily check that passes.

**The status is a record.** Calling `GET /v1/organizations/external_storage/{external_storage_id}` in the Admin API, with the `anthropic-beta: efs-2026-10-01` header, runs no test on the bucket. The `status.healthy` field holds the verdict of the most recent check that reached a result, and `status.last_checked_at` holds the time of that check. After a repair, the field therefore usually reads `false` until the next check passes. Read it again then, since the recovery event might never come.

**Working writes don't prove health.** A changed setting, such as a newly added lifecycle rule, fails the check even when objects are still being written.

**Short failures can go unseen.** When writes break and start working again in the interval between two checks, you might receive neither event, and `status.healthy` keeps its earlier value.

**Earlier failures may go unannounced.** For a bucket that was already failing when you added the storage events to an endpoint, `external_storage.failed` might not reach you, although `status.healthy` shows `false`.